A small publisher hosts copy-editing agents on one Docker machine, and editors' laptops connect straight to port 8400 on it. After an upgrade of self-hosted Claude Managed Agents from 0.14.0 to 0.20.0, requests made on the Docker host itself succeed, while the laptops can't connect.

On Docker Compose, releases after 0.14.0 listen on port 8400 only on `127.0.0.1`, the host's loopback address. Clients on other machines can't reach that address directly.

To serve remote clients, put a TLS proxy on the Docker host. The laptops connect to the proxy, which can reach port 8400 on `127.0.0.1` because it runs on the same machine. This change is specific to Docker Compose deployments upgrading from 0.14.0 or earlier, so teams with remote clients should plan the proxy along with the upgrade.